A game studio's infrastructure lead, Tomás, is setting up the service that signs in his Claude Code developers and relays their model requests. He wants its pods to act as a Google service account, and his Kubernetes cluster has node pools that were created long ago.

For Claude apps gateway on Google Kubernetes Engine (GKE), the mechanism is Workload Identity, which lets pods inherit a Google service account's credentials once it is bound to a Kubernetes service account. Tomás enables it on the cluster first. His is a Standard cluster, so the existing node pools also need `GKE_METADATA`, and he runs the second command for each pool:

```bash
gcloud container clusters update <cluster> --region="$REGION" \
  --workload-pool="${PROJECT_ID}.svc.id.goog"

gcloud container node-pools update <pool> --cluster=<cluster> \
  --region="$REGION" --workload-metadata=GKE_METADATA
```

An Autopilot cluster enables `GKE_METADATA` by default. After this, he still has to bind the two service accounts.